**Q: Integration's written. How do I test the ugly cases and ship it with Claude Code?**

Anthropic's "How to integrate APIs seamlessly" (October 27, 2025) recommends asking Claude Code to generate and run tests that cover edge cases. Its example prompts are "Create tests that reproduce this rate limit scenario," "Generate contract tests for schema validation," and "Run tests for authentication refresh during long operations." Once the tests pass, you can hand over the release step:

```
> Commit these API changes and open a PR
```

According to Anthropic, Claude Code then writes descriptive commit messages and a clear pull request (PR) description that links the changes and the test coverage.